A repeated `jti` claim is something an MCP server or gateway should accept when it receives agent identity tokens, the short-lived JWTs naming agents, from a self-hosted Claude Managed Agents server. The server does sign a new token for each tool listing and each tool call. One listing or one call, however, can take several requests, and those requests use the same token, so its `jti` shows up more than once.